**Q: Newbie here! If Claude sets a Python variable in one API request, will it still exist in my next request, or does everything start from scratch?**

It can survive, under specific conditions. The code execution tool in the beta Claude Messages API gained REPL state persistence in version `code_execution_20260120`. The state in question is the Python interpreter's own, with variable bindings as one example.

Two things have to hold besides the tool version. First, the persistence applies with programmatic tool calling. Second, it spans requests that reuse the container, so your follow-up request has to use the same container as the earlier one. When both are true, a binding such as `total = 42` made during the first request is still in the interpreter during the second.

```json
{"type": "code_execution_20260120", "name": "code_execution"}
```